Members of a chess training site upload their tournament games all week, and annotated versions go out in a Saturday digest. The Go backend calls Claude the moment each game arrives and pays the standard price, even though nobody reads the commentary for days.

Work like this suits the Message Batches API on Claude Platform. Requests sent to `POST /v1/messages/batches` are ordinary Messages API requests that run asynchronously, and they cost 50% of standard prices. The site can collect the week's games and submit them together, using `client.Messages.Batches.New` in the Go SDK.

The price of the discount is waiting. Most batches complete within 1 hour, but the maximum is 24 hours, so the schedule should allow for the full day. A submission on Thursday night leaves enough room for Saturday. Anything a player waits for on screen needs an immediate answer and doesn't belong in a batch.